**Choosing words for signing up, returning, or linking an account**

Wording can match the moment when a remote, Verified MCP connector offers Claude as a sign-in option (beta). "Sign up with Claude" fits creating an account. "Sign in with Claude", "Log in with Claude" and "Continue with Claude" are also available, and linking can be expressed as "Link your Claude account" or "Link your Claude identity". Any of the six may be used in either location on the authorization server, the login page or the `idp_hint=claude` page. Together they are the phrases listed for the Claude button.